Every request about Claude in Slack lands on the chief of staff, the only Owner of an Enterprise Claude organization. She wants her IT manager, currently an Admin, to take most of it, and each department head to look after their own channels.

On Enterprise, an Owner can delegate Claude Tag (Claude working in Slack channels) in two ways. A Claude Tag admin, a member given the `Claude Tag Admin` permission, administers most of Claude Tag, which suits the IT manager. A channel manager takes on the setup of the channels assigned to them, which suits the department heads.

The IT manager's case needs care. The permission sits on a custom role, and changing his role to Custom takes him off the built-in Admin role. She therefore has to add other permissions for him alongside `Claude Tag Admin`.